The contracts skill in the Claude for Healthcare plugin, which answers questions across a corpus of contract documents, consumes the doc-extract text extractor by importing its functions (`extract` and `resolveLit`) rather than shelling out. Its ingest caching stays on the contracts side. Other skills, fhir being the named example, take a different path and invoke doc-extract's `scripts/extract.ts` directly.